**Where the fallback clause belongs in Java and C# Claude API code**

The general fallback goes at the bottom, after the clauses for statuses that need their own treatment, such as a missing model (404) or a rate limit (429). In the Anthropic C# SDK, that fallback is the base class `AnthropicApiException`; in the Anthropic Java SDK, it is `AnthropicServiceException`. Read each column from top to bottom.

| C# | Java |
|---|---|
| `catch (AnthropicNotFoundException)` | `catch (NotFoundException)` |
| `catch (AnthropicRateLimitException)` | `catch (RateLimitException)` |
| `catch (AnthropicApiException)` | `catch (AnthropicServiceException)` |